**Code review: a Bash script that clears several settings from one Plugin**

The script uses the Claude Plugins API (Claude Enterprise organizations only; not Claude Platform (Claude Console) organizations or those with HIPAA readiness enabled). It removes an organization-owned Plugin's installation setting for each entry in `TARGETS`, using an Admin API key with the `write:plugins` scope.

```bash
for TARGET in $TARGETS; do
  curl https://api.anthropic.com/v1/organizations/plugins/$PLUGIN_ID/installation_settings/$TARGET \
      -X DELETE \
      -H 'anthropic-version: 2026-10-21' \
      -H "Authorization: Bearer $ANTHROPIC_API_KEY" &
done
wait
```

**The trailing `&` must go.** It launches every removal at once. Each removal is an installation-setting write on the same Plugin, and such writes should be sent one at a time. The server handles simultaneous ones in sequence and can answer some with `503` and `x-should-retry: true` without applying them.

**A retry is missing.** On that answer, the client should pause for a second or two and resend. A `404` on the resend means the setting is already gone.

**Pacing is missing.** The limit is 60 requests per minute per organization, and every Plugins API request that creates, changes, or deletes something draws on it.

```bash
for TARGET in $TARGETS; do
  for ATTEMPT in 1 2 3; do
    STATUS=$(curl -s -D headers.txt -o body.json -w '%{http_code}' \
      https://api.anthropic.com/v1/organizations/plugins/$PLUGIN_ID/installation_settings/$TARGET \
      -X DELETE \
      -H 'anthropic-version: 2026-10-21' \
      -H "Authorization: Bearer $ANTHROPIC_API_KEY")
    if [ "$STATUS" = 503 ] && grep -qi '^x-should-retry: true' headers.txt; then
      sleep 2
    else
      break
    fi
  done
  echo "$TARGET $STATUS"
  sleep 2
done
```

The three-attempt cap and the pause between targets are this script's own choices.